Consider a Claude Enterprise MCP tunnel installed on two clusters, with a backup copy of its credentials kept elsewhere. To stop a new install from using the same certificate authority (CA) again, you clean both clusters, switching to each install's own cluster context, name, and directory. The backup is deleted when no install uses the CA. All of this belongs to the last removal step, "Delete the stored credentials."